Late on a Sunday, a real estate agent named Luis wanted a follow-up with a floor plan attached to reach a buyer on Monday morning, after his business partner had looked over the wording.

The Spark plugin for Claude supports each step. Claude can create new emails, replies and forwards, with attachments or from saved templates; it can send them right away or schedule them for later; and it can share drafts with teammates for review. Two permissions apply. Drafting works only where write access is enabled for the account, and sending drafts works only where send access is enabled. Luis sets these in Spark Desktop > Settings > AI Agents. With write access alone, Claude can prepare the message but cannot send it.